**`generateSilentFrame(durationMs)` and its constants**

`generateSilentFrame(durationMs)` produces a block of silence for the gap-filling audio recording example in the Zoom plugin's RTMS skill. It works out the sample count as `SAMPLE_RATE * durationMs / 1000` and returns `Buffer.alloc(samples * BYTES_PER_SAMPLE)`. The example defines `SAMPLE_RATE = 16000`, `BYTES_PER_SAMPLE = 2` for 16-bit audio, and `MS_PER_FRAME = 20`, the frame length passed in when gaps in the Zoom audio are filled.

```javascript
const SAMPLE_RATE = 16000;
const BYTES_PER_SAMPLE = 2; // 16-bit
const MS_PER_FRAME = 20;

function generateSilentFrame(durationMs) {
  const samples = SAMPLE_RATE * durationMs / 1000;
  return Buffer.alloc(samples * BYTES_PER_SAMPLE);
}
```